**Q: Non-inferiority trial, clinical-trial-protocol skill. If the calculator is skipped, what happens instead?**

The skill, part of Anthropic's life-sciences repository, tells Claude to treat the case the same way as a failed run of `scripts/sample_size_calculator.py`. Claude follows the "If script fails" steps, which take an enrollment target from similar trials and add a disclaimer calling for biostatistician review and validation. It also shows the "If sample size calculation fails" warning, with the `[error message]` placeholder replaced by this exact text:

"The calculator cannot size non-inferiority trials because it takes no non-inferiority margin."

A non-inferiority design is one that shows the intervention is not worse than control.